A first-year science teacher has students reading below, at and above grade level in one class period, and he isn't sure how to phrase a request that serves them all.

Claude Academy's example for Claude Opus 5.5 in Claude Cowork gives him a pattern. The teacher in it attaches three files: a photo of a plate tectonics textbook spread, a text file of state standards, and a CSV roster showing each student's reading level. The prompt asks for:

1. A slide deck of 8–10 slides.
2. Three one-page reading handouts: Level A (below grade), B (at grade) and C (above), with the same concepts but different vocabulary and sentence length.
3. A 3-question exit ticket, a short worksheet that checks the standard, identical for everyone.

He can substitute his own page, standards and roster.